**Claude and conversational instructions**

Claude, Anthropic's AI model, is used to "speaking" conversationally, and a user can instruct it in English. A prompt, which is the text a person writes to tell Claude what to do, can therefore read like an ordinary request. For example: "Rewrite this paragraph as three short sentences for a customer newsletter." Conversational wording still needs to be precise, because Claude should be given very specific instructions about exactly what the user wants done.